**I live in the terminal. Is there a command for spinning up a design from Claude Code, or is that desktop only?**

It works in both places. Claude Design, Claude's feature for creating designs and interactive prototypes through chat, can be used from Claude Code on desktop or in the terminal. To create a new design, run this command:

```
/design
```

The command is optional. You can also describe your idea to Claude in Claude Code and ask it to turn that idea into a design.